The Working Group Lead and Interest Group Facilitator roles in the Model Context Protocol (MCP) project have five requirements under SEP-2148, the MCP Contributor Ladder created on 2026-01-15 and now Final. A candidate needs Member status on the ladder at minimum, demonstrated sustained engagement with the group's scope, good facilitation and communication skills, and the ability to represent multiple perspectives fairly. In addition, the group and its leadership must be sponsored by at least two Core Maintainers or by one Lead Maintainer.